The social-content-engine skill in Anthropic's Small Business plugin lists a workable starting cadence (how often to post and email) for three business shapes:

| Business shape | Workable starting cadence |
|---|---|
| Solo owner, no marketing help | 2 posts a week, 1 email a month |
| Owner plus an office manager | 3–4 posts a week, 1 email every two weeks |
| Has someone on marketing | 5 posts a week, weekly email |

These are starting points, matched to how much help the owner has.